**Reviewers of my hill-climb report keep asking what picture the model was given. Can the report show it beside the prompt?**

Yes, through the optional `attachments` key on that case's `results.jsonl` row. In eval hill-climbing for a Claude-powered app, `attachments` is a list of `{kind, ref, alt?}` objects, with `kind` set to `"image"`, `"file"` or `"url"`:

```json
{ "prompt_id": "case_3",
  "attachments": [{"kind": "image", "ref": "baseline/inputs/case_3.png", "alt": "input photo"}],
  "meta": {"batch": "spring-set"} }
```

The full viewer shows these with the prompt; the lite report doesn't render them, so reviewers open the referenced files directly. Keep file refs relative to the flow's root directory. `meta`, also optional, is an arbitrary dict that appears in the transcript header.